A career coach has published posts for many months. A few drew long discussions and most drew little, and she cannot say what separated them. She would like to know before planning what to write next.

The Content Studio plugin from TechWolf includes a skill for this, `analyze-performance`. It analyzes engagement patterns across published posts to identify what works. Its description names three kinds of request it is meant for: reviewing performance, finding successful patterns, and optimizing future content. Her question touches all three, since she wants to look back, spot what the strong posts share, and apply that to her plans. The skill works across posts that are already published, so her existing body of posts is the material it examines.